Linked billing (beta) in ClickHouse Cloud is the arrangement under which Anthropic bills a customer for Claude usage in that analytical database service. The customer can use an existing Anthropic commitment or pay as you go. Two limits apply. Some credits can't be used, and any subscription that ClickHouse Cloud charges is billed separately.